**Our team uses Go, Java, C# and PHP. Is the path to agents and sessions the same shape in all four SDKs for Claude Managed Agents on Amazon Bedrock?**

It isn't. For the Amazon Bedrock beta, Go and Java place the resources under a Bedrock namespace, while C# and PHP put them directly under beta.

- **Go:** `client.Beta.Bedrock.Agents`, `client.Beta.Bedrock.Sessions`, `client.Beta.Bedrock.MemoryStores`
- **Java:** `client.beta().bedrock().agents()`, `client.beta().bedrock().sessions()`, `client.beta().bedrock().memoryStores()`
- **C#:** `client.Beta.Agents`, `client.Beta.Sessions`, `client.Beta.MemoryStores`
- **PHP:** `$client->beta->agents`, `$client->beta->sessions`, `$client->beta->memoryStores`

Agents, sessions and memory stores are the three Managed Agents resources that the SDK supports on Bedrock. When you port code between these languages, add the Bedrock segment for Go and Java and drop it for C# and PHP.